**Count the cases first**

How many eval cases show this failing behavior? The answer, and not the vividness of any one transcript, should set how much of a Claude-powered app's prompt gets changed in a hill-climbing round. A sound proposal names the traces that motivated it and puts a description of the behavior into the prompt, leaving the text of the failed cases out. Rebuilding the prompt around a lone failure lowers scores more often than any other error, and it goes by the name overgeneralizing from one case.